**When a third-party connector draws its own interface inside a Claude conversation, what contains it? Can it reach out to whatever website it likes?**

Claude applies limits to every interactive connector's app. The app runs in a sandboxed frame, and the connector has to declare in advance which external domains its app needs to contact.

Those limits cover where the app runs and what it can contact. They aren't a review of what it shows: the connector's developer provides the app and is responsible for its content, so trust it only as far as you trust that developer. Its actions in the connected service are separately limited to what you allowed when you connected the connector.